**Q: I heard Claude Code strips tokens from every MCP header script's environment. Does my own user-scope helper lose access to its token variable too?**

It keeps it. Claude Code removes credential environment variables only for a `headersHelper` (the command that generates an MCP server's headers at connection time) that a repository or plugin supplies. Where you configured the server decides this, and the variables are not removed for:

- a server at user scope or local scope
- a server in managed MCP
- a server from a claude.ai connector
- a server supplied by the SDK or by `--mcp-config`
- an inline server in an agent file from `~/.claude/agents/`, from managed settings, or passed with `--agents`

Moving the same server into a project `.mcp.json` or a plugin would change the outcome, because those helpers run without the credentials.